`agent`, `environment_id` and `title` are the arguments passed to `client.beta.sessions.create(...)` in this Python SDK example, which runs a Claude Managed Agents (beta) agent built in the Claude Console. The agent ID goes in `agent`, with no `_id` suffix on the argument name, while the environment ID goes in `environment_id`.

```python
session = client.beta.sessions.create(
    agent="agent_01J8XkN5uT3vHpLqRfWdY2",
    environment_id="env_01K2mPsT7hNwR4jXuLvCqD8",
    title="My first session",
)
```